To avoid typing long strings, the author of a screenplay-formatting tool wrote a helper that turns a family and version into an Amazon Bedrock model name. It handles Claude Opus 4.7 correctly, but its output for Claude Opus 4.6 doesn't match the listed ID.

Most base model IDs on `bedrock-runtime` do follow `anthropic.claude-{family}-{version}` with nothing after it:

```text
anthropic.claude-fable-5-2
anthropic.claude-opus-4-7
anthropic.claude-sonnet-4-6
anthropic.claude-haiku-5-5
```

Claude Opus 4.6 breaks the pattern by ending in `-v1`: `anthropic.claude-opus-4-6-v1`. Claude Sonnet 4.6 shares the version number yet has no suffix. Claude Haiku 4.5, Opus 4.5, Opus 4.1 and Sonnet 4.5 differ too, with dated IDs ending in `-v1:0`. The helper needs explicit entries for these five, plus a routing prefix on each call, as in `global.anthropic.claude-opus-4-6-v1`.